**An OpenAI error object at the end of a stream**

If the last `data:` line of a streamed `/v1/chat/completions` response from the Claude API contains an OpenAI error object with `billing_error` in `error.code`, and no `[DONE]` follows, the reply was cut for billing reasons. The HTTP status still reads `200`, so a check on status alone treats the call as a success. In Claude Platform OAuth linked billing (beta), where requests are billed to a customer's organization, this pattern is how `linked_organization_billing_unavailable` appears on that endpoint's streams.